`pluginSuggestionMarketplaces` is a managed-only Claude Code setting that lists the plugin marketplaces allowed to supply contextual install suggestions. Plugins from a listed marketplace can show up in two places: in spinner tips, and pinned at the top of the **Discover** tab of `/plugin`. The suggestions themselves originate in the `relevance` declaration that each plugin carries in its marketplace entry. A listed name works only if the marketplace is registered on the machine and its source is declared in the same managed settings, a declaration that the official marketplace can skip.